Team and Enterprise owners have two jobs in the move from standalone Claude Design (claude.ai/design) to Claude. First, they check that artifacts and design systems are turned on for the organization; on Enterprise plans, design systems are off by default. Second, they set a default design system, which helps members get the most out of artifacts. Members can ask their organization's owner to set one.